A reporter at a regional newspaper is drafting an explainer after several readers asked whether Anthropic anticipates trouble each time it gives people another way to use Claude. He had planned to guess from general coverage of chatbots.

He does not need to guess, because Anthropic's approach to user safety addresses the question directly. Anthropic expects that as it launches new ways for people to interact with Claude, new types of potential harm will materialize. The examples it names are the generation of misinformation, objectionable content, and hate speech, and it leaves the list open by adding other misuses.

His article should present these as harms Anthropic expects could appear, and should not treat the named examples as a complete catalog. He can add that Anthropic says it is investing in additional safety features while doing its best to mitigate harm.